The way a publisher logs in to the MCP Registry (in preview) has to fit the namespace format of the Model Context Protocol (MCP) server's name, which is set by the `name` property in `server.json`. Someone who authenticates with `mcp-publisher login github` but gives the server a name that doesn't begin with `io.github.your-username/` has such a mismatch. When the authentication method and the namespace format disagree, publishing fails with the message "You do not have permission to publish this server".